**Deciding whether an Agent Skill really helps**

Two teammates disagree about whether a revised Agent Skill performs better than the previous draft. The way to settle the question is measurement against test scenarios, each giving Claude a task and listing what a successful result looks like. If the team wants a system that executes these scenarios, it can build its own, because a built-in way to run them does not currently exist. Such scenarios are called evaluations, and Anthropic's guidance treats them as the source of truth for Skill effectiveness.